**Q: Splitting an ad into three Seedance 2.0 R2V segments. My understanding is the voice will change between them unless I feed in audio from the first one. Correct?**

Correct. Seedance 2.0 Reference-to-Video has native audio on by default, and the QuickDesign skill says that it generates a fresh voice character for every segment unless `--reference-audio` locks the voice to a prior segment. For multi-segment videos, the skill's instruction is to always extract the audio from segment 1 and pass it as the reference. That clip gets the positional label `@Audio1`, and you can name `@Audio1` in the prompt if you want the link to be explicit, though that step is optional.